With an environment key in `ANTHROPIC_ENVIRONMENT_KEY` and an ID in `ANTHROPIC_ENVIRONMENT_ID`, a Python program can poll nonstop for self-hosted Claude Managed Agents (beta) work. Read both values from `os.environ`, make sure `/workspace` exists, and run this inside an async function:

```python
async with AsyncAnthropic(auth_token=environment_key) as client:
    worker = EnvironmentWorker(
        client,
        environment_id=environment_id,
        environment_key=environment_key,
        workdir="/workspace",
    )
    task = asyncio.create_task(worker.run())
    await task
```

The class doing the polling is `EnvironmentWorker`, imported from `anthropic.lib.environments`. To stop it, cancel the task and don't kill the process.